**Q: If the earnings-analysis skill builds a chart for my Word report, is pasting a URL underneath it good enough as a citation?**

No. Citations are mandatory in the `earnings-analysis` skill from `anthropics/financial-services`, and every figure and table must cite specific sources with clickable hyperlinks. Plain text URLs do not qualify. In Word, the document names appear as blue, underlined links that the reader can Ctrl+Click to open the source directly. The skill's pattern looks like this:

```
Source: Q3 2024 10-Q filed November 8, 2024; Company earnings release
        [Hyperlink "10-Q" to: https://www.sec.gov/cgi-bin/viewer?accession=...]
        [Hyperlink "earnings release" to: https://investor.company.com/news/q3-2024]
```

Here "10-Q" and "earnings release" are the display text that carries each link.